When several teams or projects share one Claude Platform organization, an administrator may want to stop any one of them from overusing resources and to keep the distribution fair. Each workspace can be given its own cap on spending and its own rate caps for this purpose. The caps can sit below what the organization is allowed, and they never lift the organization's limits. These per-workspace settings are called workspace limits.